Seeing 588 tokens listed for `tool_choice` `any` or `tool`, alongside 496 for `auto` or `none`, points to the three version 4.5 models in the Claude API's tool use pricing. Those tokens pay for the system prompt that the API adds automatically to enable tool use when a request provides at least one tool. The models are Claude Opus 4.5, Claude Haiku 4.5 and Claude Sonnet 4.5. The last one has been retired, and Amazon Bedrock (bedrock-runtime) is the exception to that retirement.